`guzzlehttp/guzzle` is installed alongside `anthropic-ai/sdk` when a PHP project is prepared for Claude Managed Agents. A single Composer command names both packages. The SDK version matters too: Anthropic's PHP examples for Managed Agents need version 1.0.0 or newer of the SDK, since earlier versions require a `type:` argument on most `::with()` calls.

```bash
composer require "anthropic-ai/sdk" "guzzlehttp/guzzle"
```